**`SELF_HOSTED_RUNNER_HOST_CONFIG_DIR`**

`SELF_HOSTED_RUNNER_HOST_CONFIG_DIR` changes where a Claude Code self-hosted runner takes the configuration it seeds into sessions. By default the runner seeds each session's config directory from a startup snapshot of the host's `~/.claude/`. Set the variable to another path to seed from there, or point it at an empty directory to disable seeding. Self-hosted environments, which run cloud sessions on your own infrastructure, are in public beta on Team and Enterprise plans.